**Q: My understanding is that draft-response in Anthropic's customer-support plugin is only for routine product questions, and the awkward messages still have to be written by hand. Is that right?**

No, its intended uses are wider than that. Answering a product question is one of them, but the skill's description also names responding to an escalation or outage, delivering bad news such as a delay or a won't-fix, declining a feature request, and replying to a billing issue. Several of those are the awkward messages you have in mind. One of the skill's own usage examples involves a customer whose integration has been down for 2 days, and another involves a customer who hit a billing error and wants a resolution ASAP.